One million input tokens plus one million output tokens cost $48 at base price on Claude Fable 5.2 ($8 plus $40), $24 on Claude Opus 5.6 ($4 plus $20) and $12 on Claude Sonnet 5.6 ($2 plus $10). Claude Haiku 5.5 is priced from $0.10 per million input tokens and from $0.50 per million output tokens. A developer who wants to pay half of these base rates can send the work as Batch API requests.